While debugging odd colors in a Linux meeting viewer, an embedded-systems developer suspects he is pointing at the wrong parts of the frame buffer and wants the correct offsets to check against. The GTK example in the partner-built Zoom plugin (anthropics/knowledge-work-plugins) passes one YUV buffer, `yuvData`, to `SDL_UpdateYUVTexture` as three planes, each with a start address and a pitch value. The Y plane begins at `yuvData` with pitch `width`. The U plane begins at `yuvData + width * height` with pitch `width / 2`. The V plane begins at `yuvData + width * height * 5/4`, also with pitch `width / 2`.

```cpp
SDL_UpdateYUVTexture(m_texture, nullptr,
    yuvData,                           // Y plane
    width,                             // Y pitch
    yuvData + width * height,          // U plane
    width / 2,                         // U pitch
    yuvData + width * height * 5/4,    // V plane
    width / 2);                        // V pitch
```